Some clients want to see every holding and others want a one-page summary, so the amount of detail in a performance report is adjusted to the person receiving it. A standard template is still used so that reports stay consistent from one client to the next. Both points are guidance from client-report, a skill in the meeting-prep-agent plugin of Anthropic's anthropics/financial-services repository.